**Brand-new Claude Enterprise MCP tunnel here. I built and pushed images with our forward proxy's CA, and now I'm supposed to pin digests, but I have no `values.yaml` or `.env` to put them in. Did I miss something?**

You didn't. A new install handles the forward proxy work before the Helm or Docker Compose setup starts, so the install's own files may not exist yet. Those files are `values.yaml` on Helm, or `docker-compose.yaml` and `.env` on Docker Compose.

At the pinning step, write down the repository and digest of each image that you built (`tunnel-gateway`, `tunnel-client`, or both) and skip the file edits. Editing the files at that step applies when they're already written, as with a running stack or a failed setup.